**Where country, entity type and account status appear on a user profile**

Code that reads a Claude API user profile and looks for the entity's `country` (`"US"` in the example response), `entity_type` (`"business"`) or `account_status` (`"active"`) finds them nested one level down. The same nested object also shows `reference_id` (`"user_12345"`), `onboarded_at` (`"2024-11-02T08:15:00Z"`), `email_hash` and `name_hash`. That object is `external_user_details`, the platform's own statement about the entity, as it appears in the example returned by Update User Profile, `POST /v1/user_profiles/{user_profile_id}`.